A photo-printing shop runs its order-testing agent on a pool of machines whose browser windows open at different sizes. When a session hops from a wide window to a narrow one, the pictures sent to `claude-haiku-5-5` change dimensions midway. The developer looks for a width and height setting to pin things down.

The browser use tool has none. Its entry in the `tools` array declares no display dimensions:

```json
{ "type": "browser_toolset_20260801" }
```

Claude works out the viewport size from the images that the application returns for `screenshot` calls, and it expresses click coordinates in that pixel space. Consistency is therefore up to the executor, the code that drives the browser. It should fix the viewport on every machine in the pool and return all screenshots at one size.